**Q: A laptop got shut down halfway through our nightly Claude Desktop offline update on Ubuntu. Do I need to touch it? We've also since pulled that release from our apt repo.**

Ordinarily you wouldn't. An interrupted scheduled update of the offline package finishes the next time the daily update commands run (`dpkg --configure -a`, `apt-get update`, the `apt-get install --only-upgrade` command, and `apt-get clean`).

Your case is the exception, because your repository no longer holds the new version. Run this on the device:

```bash
sudo apt-get install --reinstall claude-desktop
```

It restores the version that the device had before the update. For that reason, keep the earlier version in your repository until every device has the new one.